**My MCP server dumps the whole record on every call and returns "Something went wrong" on failure. Would that hold up in Anthropic's directory review?**

Both habits conflict with the Anthropic Software Directory Policy's requirements for Model Context Protocol (MCP) servers.

On failures, servers must handle errors gracefully and give helpful feedback. A generic message like "Something went wrong" is what the policy tells developers to avoid.

On output size, servers must be frugal with tokens. The number of tokens a tool call uses should be roughly in proportion to the complexity or impact of the task, so a simple lookup shouldn't return a large block of unneeded text. When possible, give users options to exclude unnecessary text from the response.